**Q: Where do I submit a skill to Claude's directory? I can't work out how to list one by itself.**

You can't list one by itself, because skills aren't a standalone submission type in Claude's directory. To distribute skills there, bundle them in a plugin and submit the plugin.

Don't try the **MCP connector** option in the developer portal at claude.ai/directory/manage for this. A connector submission is an MCP server, specifically a remote one reachable at an `https://` URL, and it produces a Connectors Directory listing. Plugins have their own submission process. Eligibility doesn't change between the two: anyone on a paid Claude plan can submit through the portal, and the plan, role and organization requirements are the same for plugins and connectors.